# Troubleshooting: a spend limit increase request is missing from the list

**Symptom.** You call `GET /v1/organizations/spend_limit_increase_requests`, a beta organization endpoint of the Claude API, and a request that you expected does not appear in the results.

**Check whether the requester is still a member.** The endpoint excludes any request whose requester no longer belongs to the organization. A request from someone who has left is dropped from the list, even when you send no filters.

**Check the status filter.** If your call includes `status[]`, only requests with the statuses that you named are returned. A request that has been approved or denied won't match a filter for `"pending"`. The accepted values are `"approved"`, `"denied"` and `"pending"`, and removing `status[]` entirely returns all of them.

**Check the requester filter.** The `actor_ids[]` parameter filters by the person who made the request, and it expects `user_...` tagged IDs such as `user_01WxYzAbCdEfGhJkMnPqRsTu`. Confirm that you passed that kind of ID, rather than a name or an email address, and that it is the requester's ID.

**Check how many results you read.** Without a `limit`, a response holds at most 20 requests. Results are ordered most recent first, so an older request can fall beyond the first response. You can raise `limit` as high as 1000; its minimum is 1.

**Check for another page.** Look at `next_page` in the response, which is a string or null. When it is a string, send that value in the `page` query parameter to continue. The value is an opaque cursor, so pass it back unchanged instead of building a page number of your own.